A game developer uses one Claude account for everything, and the workflows he enabled for slide decks and marketing copy now turn up in his coding terminal, where he has no use for them. He has been switching them off in the Claude app before each coding session and back on afterward.

Those workflows are skills, and Claude Code v2.1.273 or later syncs enabled skills when signed in with the same Claude account (not with an API key, and not on a cloud provider such as Amazon Bedrock). One setting ends the back-and-forth: in his Claude Code settings, he sets `syncClaudeAiSkills` to `false`. Skills from his Claude account then stop syncing into Claude Code, and he no longer has to disable them in the app before coding.